S&P - Deterministic Retrieval is a plugin in the Claude marketplace, listed at claude.com/marketplace/plugins/s-p-global with the tagline "Deterministic access to S&P Global data". It provides structured, API-driven access to S&P Global data. The listing names its intended users as large language models (LLMs) and agent-based systems that know exactly what they need.